A graduate student tracing citations in a migration record opens the Python decoder at a cited line and wonders whether such references can be off by a line. In the toml 0.10.2 run preserved in Anthropic's code-migration-kit-with-claude-code repository, they were. That run migrated the Python library toml to TypeScript, and its inventory rows cited line numbers in the original code. The audit called "skeptic round 1" found off-by-one citations in 3 decoder rows: one citation of line 35 was corrected to 36, and two citations of line 148 were corrected to 149. The same review noticed that one recursive `load` call had been mislabeled as a forward to `loads`. None of these rows was refuted; all 20 inventory rows were confirmed, and these fixes counted as corrections to evidence quality. The student should follow the corrected numbers, 36 and 149.